Tools running in a self-hosted sandbox are missing from OpenTelemetry traces when only API tracing, the option configured in the Claude Console or with the Admin API, is in use. Client tools handled by the tool runner are missing too, along with other Anthropic SDK requests such as uploading files. On Claude Platform, the option that captures these three, with or without API tracing beside it, is SDK tracing.